The cold-call-prep skill in the Law Student plugin of Anthropic's anthropics/claude-for-legal repository ties the confidence of its predicted class questions to what the student supplies. Given case text or casebook excerpts, Claude is to predict questions from the actual text and can be confident. Given only a case name, Claude works from what it knows of the case, puts an `[UNCERTAIN]` flag on any question that depends on details it isn't sure of, and strongly recommends pasting the case or casebook treatment first.